A real-estate analyst, Carlos, runs a research agent overnight. His homemade limiter kills the job once enough tokens are spent, and he often wakes up to a pile of notes with no summary, because the agent had no idea the end was near.

The `taskBudget` option in the TypeScript Agent SDK addresses that gap. It has the shape `{ total: number }` and sets an API-side task budget measured in tokens. When it is set, the model is told its remaining token budget so that it can pace its tool use and wrap up before the limit.

```typescript
query({
  prompt: "Compare rental listings and write a summary",
  options: { taskBudget: { total: 200000 } },
});
```

The option is alpha, and it is undefined unless he sets it.